Three unused keys sit in a craft brewery's AWS KMS inventory: an asymmetric one, one in a different region, and one in a subsidiary's account. The developer of its wholesale-ordering assistant, built on Claude Platform on AWS, wonders whether any can serve as a customer-managed encryption key (CMEK).

Each fails a requirement. A CMEK key for Claude Platform on AWS is created in the AWS account that hosts the organization and in the same region as the workspace, with these options:

- **Key type:** Symmetric
- **Key usage:** Encrypt and decrypt
- **Key material origin:** KMS
- **Regionality:** Single-Region key

The last two appear under **Advanced options** on the Configure key step of the KMS console's Create key wizard. She creates a new key with those settings after switching the console to the workspace's region.